Priya maintains a small web agency's client sites. She switched on an add-on in Claude Code, and instead of a confirmation she got `couldn't turn on <plugin>`, with the plugin's name filled in. Last week a similar tweak ended with `a settings change wasn't saved`.

Both Claude Code messages have the same first remedy. Two files need to be writable: her personal `~/.claude/settings.json` and the project's `.claude/settings.local.json`. Priya should fix write access on both and then repeat the change she was making.

That remedy doesn't cover every case. If another tool generates the settings file, the problem is a change getting lost in new sessions, which has its own fix. If one of the files isn't valid, it needs repairing as a broken settings file.